**Shortest Python call to ask Claude about a hosted image?** *No HTTP client, no `base64` import, if possible.*

Use an image block with a `url` source. The request references the image by its address, so your code skips both the download and the encoding step, and `anthropic` is the only import:

```python
import anthropic

message = anthropic.Anthropic().messages.create(
    model="claude-opus-5-6",
    max_tokens=1024,
    messages=[{"role": "user", "content": [
        {"type": "image", "source": {
            "type": "url",
            "url": "https://platform.claude.com/docs/images/vision-example.jpg",
        }},
        {"type": "text", "text": "What is in the above image?"},
    ]}],
)
print(next(block.text for block in message.content if block.type == "text"))
```

This Messages API call runs on Claude Opus 5.6. The image block and the `text` block with your question share the `user` message's `content` array. The last line prints the first `text` block of the response.